`--json-schema` makes the Claude Code CLI return validated JSON output that matches a JSON Schema, delivered after the agent completes its workflow. The flag works in print mode only. In this example, `{...}` stands for your property definitions:

```bash
claude -p --json-schema '{"type":"object","properties":{...}}' "query"
```

An invalid schema causes Claude Code to exit with an error. The schema's `format` keyword is accepted, but as an annotation: Claude Code performs no client-side validation of it.